**Q: If we deploy the Claude Code HIPAA settings example exactly as published, we can assume our configuration is good enough for our environment, right?**

No. The README for the example, `examples/settings/README-hipaa.md` in the anthropics/claude-code GitHub repository, carries a warning on this point. It calls the files "a sample that we recommend as a starting point." The warning goes on: "Your organization is responsible for deciding what its own environment needs and for confirming that its configuration meets those needs." Both jobs, working out the requirements and checking that the deployed settings satisfy them, stay with you. The settings file also holds placeholders, such as the organization ID and the proxy address, that have to be edited before deployment.